On Monday, a choir director who codes on the side subscribed to Claude Max inside Claude for Android. By Wednesday he wants to start a script that drafts rehearsal reminders through the API, and he wonders whether buying on a phone disqualified him from the funding he heard about.

It didn't. Claude Max, Ultra, and Team plans include monthly Claude API credits, and plans purchased through Claude for iOS or Claude for Android are eligible. Two things stand between him and the credits:

- **Time.** New subscribers can claim after 7 days on an eligible plan, and he has had two. The plan must also be active and in good standing.
- **Place.** The claim is made on claude.ai in a web browser.

Once the 7 days have passed, he opens **Settings > Billing** on claude.ai and links a Claude Console organization.